Before a lab manager named Aiko gives another Slack channel the same access that her research group uses with Claude, she wants to see what standing directions come along with that access. Her colleague who maintains their Terraform offers to look.

The access is held in a Bundle, a named set of connectors, Plugins, repositories, credentials, and domains that Claude can use in a Slack channel or workspace. The Anthropic Terraform provider's `anthropic_beta_claude_tag_bundle` data source exposes a read-only String attribute called `instructions`. It holds instructions for Claude, and they are added to the instructions of every session that can use the Bundle.

Her colleague sets `bundle_id` to the Bundle's `capp_` identifier and reads `instructions`. A null value means the Bundle has none. Because the attribute is read-only, this data source shows the text and does not set it.